Resumable Messages, a beta feature of the Claude API, can be driven by an SDK that resumes a turn automatically. In that setup, spend is controlled by setting the SDK's limit on resuming requests. The limit matters because the API bills each request of the turn that it serves, and `max_tokens` restricts only one request.